The `Authorization` header is how the reference example for the Claude API's Get RBAC Group endpoint authenticates. Its value is the word `Bearer`, a space, and then the API key, which the example reads from the shell variable `ANTHROPIC_API_KEY`:

```bash
-H "Authorization: Bearer $ANTHROPIC_API_KEY"
```

Get RBAC Group retrieves an RBAC (role-based access control) Group by ID. It is a beta organization endpoint open to Claude Enterprise organizations only.